Someone who wants to draft a proposal, quote, contract or NDA (non-disclosure agreement), get it signed electronically and follow who has signed, all while working in an AI assistant, is the user that one Claude marketplace entry addresses. Its description covers three steps: creating the document, sending it for e-signature (eSign) and tracking signatures. The entry is the PandaDoc plugin, found at claude.com/marketplace/plugins/pandadoc.